The buyer-list skill, included in the Investment Banking plugin of Anthropic's anthropics/financial-services repository, gives financial sponsors (private-equity and other financial buyers) their own assessment table. It has six columns: Sponsor, Fund Size, Sector Focus, Portfolio Overlap, Recent Activity and Priority. The Priority column takes a rating of A/B/C, and the table is filled in for each sponsor on the list.